**Q: Which Zoho Books calls does the report-builder skill use for revenue, expenses and sales breakdowns?**

For Zoho Books, the report-builder skill in Anthropic's Small Business plugin assembles these from list calls. Invoiced revenue comes from `list_invoices` by date range, with `response_option=3` for the summed total. The skill uses `customer_id` for revenue by customer and `item_id` for revenue by item. Expenses come from `list_expenses` by date range, grouped on `account_name` or `vendor_name`.

Sales by customer or product also come from `list_invoices`, grouped by `customer_name` or by the line-level `item_name`. Orders that have not yet been invoiced come from `list_sales_orders`.